**Message threads: scope and a namesake**

Message threads are a beta feature found only on the Claude Messages API, where the `thread` field on `POST /v1/messages` lets the server hold a conversation briefly. They have no API for listing, reading or deleting a thread. The similar name in Managed Agents refers to something else: a session thread lives inside a Managed Agents session, is a separate feature, and has endpoints of its own.